**Q: Ads Manager shows one total, our analytics tool shows another, and the CRM disagrees with both. Can a Claude plugin help me explain that to my team?**

For OpenAI ChatGPT Ads, the OpenAI Ads Optimizer plugin by Automations.app, listed in the Claude marketplace, includes a skill aimed at this situation. It is called `attribution-reconciliation`, and Automations.app says it explains differences between Ads Manager, analytics and CRM (customer relationship management) totals. The skill does this using matched definitions and uncertainty, so the explanation compares figures on matched definitions and takes uncertainty into account. The plugin's skills are independent and educational, with no affiliation to or endorsement from OpenAI.